**Q: So when the shopping agent in Claude Commerce Agents calls `checkout`, the order gets placed and the card charged?**

No. Nothing in Anthropic's anthropics/commerce-agents repository places an order or takes payment. The `checkout` tool ends the agent's part by rendering the cart, and you pick one of three handoffs for the checkout card. If checkout is a route in your own app, the card links to that route by default and you implement nothing. If your platform hosts checkout because its cart API cannot take payment server-side, `checkout_handoff` returns the URL for this cart and the card opens it. In a marketplace where each seller checks out separately, `checkout_handoff` returns one entry per seller, and the card shows one link for each.